Calling the workspace list endpoint with `include_inherited=true` in Claude's Rate Limits API (Admin API) returns the groups for which you can set limits on that workspace. Each entry carries a `rate_limit_id`, including entries for groups the workspace hasn't overridden so far. That ID is what the `POST` request for setting workspace rate limits expects in its path. In the Python SDK:

```python
client = anthropic.Anthropic()

rate_limits = client.organization.workspaces.rate_limits.list(
    "wrkspc_01JwQvzr7rXLA5AGx3HKfFUJ",
    include_inherited=True,
)
```